**Re-check loop (Claude Managed Agents, beta)**

A re-check loop is one kind of client-side second pass; opening another session and making another model call are two more. For an agent that answers one question at a time, each pass that checks an answer, votes on it or asks for a new one multiplies the cost of every answer. The advice to leave such passes out stands no matter how strongly a request stresses accuracy. When a user explicitly asks for a checker, build it and state what it adds to each answer's cost.